`kind: "peer"` in the TypeScript Agent SDK's `SDKMessageOrigin` type marks a message from another Claude Code agent. The sender can be an in-process teammate or subagent, or a cross-session peer, meaning another of the user's Claude Code sessions. The desktop app, which relays such messages between sessions, declares this kind. It isn't meant for application code: to relay another agent's output from your own application, set `isSynthetic` and `client_composed` to `true` and leave `origin` unset.